**An unfamiliar failure while building the bucket**

Some failures in setting up a Google Cloud Storage bucket for Enterprise Frontier Safeguards customer-owned storage (beta) match none of the cases that have a dedicated remedy, whether they come from Terraform or from **Test setup** in the Claude Console. Return to the folder you used before, keep every value as it was, and apply a second time. One timing rule exists for fresh projects: should Google Cloud refuse the bucket or a grant there, let 10 minutes pass. The command you rerun in both situations is `terraform apply`.